Timing determines how a file gets onto a Claude Managed Agents session in Ruby. If the session does not exist yet, the file is listed in the `resources:` array given to `client.beta.sessions.create`. Once the session is open, an extra file needs a separate call that passes the session ID, `type: "file"` and the uploaded file's ID. That call, also in the beta namespace, is `client.beta.sessions.resources.add`.

```ruby
resource = client.beta.sessions.resources.add(
  session.id,
  type: "file",
  file_id: file.id
)
puts resource.id # "sesrsc_01ABC..."
```